Users of a trip-expense chat app complain that typing "skip the March receipts" does nothing until the agent has finished its lookups. The developer's program prompts for input only between rounds of reading events, and queues whatever is typed.

The session behind the app is a Claude Managed Agents session created with async tools, so the agent is able to answer messages while tool calls are running. The delay comes from the client's structure. User input should be read outside the loop that consumes the event stream, and each message should go out immediately through `events.send`, which is `client.beta.sessions.events.send` in the Python SDK. Open tool calls are no reason to hold a message back. The client thus does its jobs side by side: one part keeps reading the stream, slow tools run in the background, and another part forwards what the user types.